**Q: Can I write one generic merge function to compute Claude's final Slack settings, something like "most specific level wins"?**

A single rule won't give correct results. In Claude Tag (Claude as a Slack teammate), settings exist at three levels. Your organization's Slack defaults in claude.ai are inherited by each Slack workspace, and each workspace's settings are inherited by its channels. Every setting, however, has its own inheritance rule.

Two examples show the difference. A channel can turn Claude on while its workspace keeps Claude off. Instructions behave additively: a channel's instructions add to the workspace's rather than replacing them. "Most specific wins" would drop the workspace instructions. If you automate this with the Claude Tag API (beta, Claude Enterprise only), handle each setting by its own rule.